Yesterday Priyanka, a freelance translator, had two choices in Claude's message box. Today she opened an incognito chat to try out a few phrasings, then wanted to hand Claude a longer job assembling a glossary document, and the choices were gone. The longer job belongs in Claude Cowork, where Claude works through the steps toward an outcome she describes. An incognito chat doesn't offer Cowork, so on accounts that normally list **Chat** and **Cowork** as separate options, both are hidden while incognito is on. To get them back, Priyanka turns off incognito. She can then select **Cowork** in the message box, describe the glossary in everyday language, and send the message to start the session.